**Accumulator and exit condition for thread previews**

An accumulator is the client-side state that gathers preview deltas into the text generated so far. When reading live previews from a subagent's thread stream in a Claude Managed Agents (beta) multiagent session, run one accumulator per connection. The read loop also needs a stopping point, and that is the `session.thread_status_idle` event, which indicates that the thread is awaiting input or has paused at the session's shared budget.